**How severe are Code Review's open findings?**

Sometimes an approval rule needs more than whether Code Review passed or failed: it needs to know how serious the remaining open findings are. Claude Approvals reports that on a three-value scale of `none`, `minimal`, and `high`. To read the value in a rule of the policy file `.claude/approvals.yml`, write `claude/code_review.severity`. The capability is part of the Claude Approvals public beta, available with Team and Enterprise plans.